Before his first type check, a computer science student named Leon has spent an evening trying to decide which compiler options suit the TypeScript event handlers he wrote for Claude Code.

He can skip that work. His project is a mod, a Claude Code plugin (v2.1.287 or later) whose entry file is called the hooks module. When Claude Code loads a mod from `--plugin-dir` in an interactive session, or loads a mod that Claude wrote, it fills the mod's `.claude-plugin/types/` directory. One of the generated files is a `tsconfig.json` with compiler options that fit a hooks module.

If the mod has no `tsconfig.json` of its own, Claude Code also adds one at the mod's root that extends the generated file. Leon's mod has none, so after one interactive load both his editor and this command type-check it without more setup:

```bash
tsc -p ./first-mod
```